# Questions a Team Lead Might Ask About Championing Claude Code

**An engineer on my team wants to drive Claude Code adoption. Is there guidance for that?**
Yes. The Claude Help Center has a guide called the Claude Code champion kit, where "champion" means the engineer who uses the tool well and helps others follow. Besides describing the champion's behaviors, it contains a thirty-day playbook, advice on responding to common concerns, and a quick-reference sheet that can be handed to anyone.

**Does the engineer have to do everything in it?**
No. The kit collects patterns that have worked across many engineering organizations. The champion uses what fits the team and sets the rest aside.

**How much time should I expect this to take?**
The activities are sized for a normal working week:

| Activity | Time per week |
| --- | --- |
| Posting wins and prompts | About 15 minutes |
| Answering questions in a shared channel | About 20 minutes |
| Hosting a weekly show-and-tell thread | About 5 minutes |
| Optional pairing or walkthroughs | 0–30 minutes |

It is worth settling these expectations between champion and lead.

**What happens when the champion's attention moves to another project?**
One of the champion behaviors, called growing the circle, exists for that case. The champion starts a few lightweight habits that recur, such as a dedicated channel or a weekly thread, so momentum does not rest on one individual. Adoption that relies on a single person is fragile, whereas adoption held up by shared habits keeps compounding on its own.